To save effort, the engineer behind a Claude-powered translation service for manufacturers plans to attach one client's storage bucket to the shared workspace that already carries requests from six other factories, then forward flagged items to that client by email.

Enterprise Frontier Safeguards (EFS) on Claude Platform works differently when a customer holds their own bucket. The vendor sends that customer's traffic through a workspace linked to that customer alone, with the customer's Amazon S3 or Google Cloud Storage bucket attached, plus the customer's key if they hold one. The other factories' requests stay out of it. Forwarding is unnecessary too, because the customer's own team reviews their Safety Cases, the records that show part of the text of the requests involved. The engineer therefore sets up a linked workspace for this manufacturer and routes only its translation requests there.